**Measuring fast mode fairly**

Fast mode on the Claude API, set by the `speed` field, is judged by measuring it on the developer's own workload. Its cost counts against the cost limit for the application. Any report of its results should show, beside them, what changes that add no cost achieve on their own. The relevant ones reduce output tokens, through a specified output shape or a lower effort level (effort sets how many tokens the model spends), and they move the same latency term. Those changes need the quality eval just as much as fast mode does.